**When a path that srt meant to open stays unreadable**

Sandboxed commands on Windows sometimes cannot read a profile object that Anthropic Sandbox Runtime (srt) intended to make readable. One cause is an access list that the profile read grant (alpha) was unable to write. The effect extends downward for a directory whose children receive individual grants: none of its contents gets a grant. Such an object does not make the grant fail, and srt reports it under the label `notGranted`.